**Prefix checks: nine supported model IDs**

Prefix checks on thinking blocks are a stable Claude Platform feature that compares the `system`, `tools`, and messages ahead of each block a request sends back. Nine models are listed as supported:

- Fable: `claude-fable-5-2`, `claude-fable-5-1`
- Mythos: `claude-mythos-5-2`, `claude-mythos-5-1`
- Opus: `claude-opus-5-6`, `claude-opus-5-5`
- Sonnet: `claude-sonnet-5-6`, `claude-sonnet-5-5`
- Haiku: `claude-haiku-5-5`